**Client-side fallback and async tools**

Client-side fallback, in which the application itself switches to another model, is bound by the same requirement as the server-side `fallbacks` setting of the Claude Messages API. Whenever the request has the wait tool, a running result (an async call reported as still in progress), or a late result (one sent later for such a call), the model that the application falls back to must support async tools.